A session in Claude Managed Agents (beta) is a stateful resource. Its transcript persists until the developer deletes it, so removing a transcript is an action the developer takes. Sessions are reached through the `/v1/sessions` endpoint. Managed Agents is not eligible for zero data retention (ZDR), and the single exception to that status is self-hosted Managed Agents under Legacy ZDR.